Anthropic's case study of the National Domestic Workers Alliance describes the isolation of domestic work as the central challenge. A domestic worker is usually the only worker in their workplace, with no HR department, no manager to escalate to, and no coworkers to compare notes with. For decades the occupation also sat outside many basic labor protections, such as minimum wage and social security. Some of this has changed, the case study says, but enforcing those protections or negotiating for anything beyond the legal minimum still falls to each individual worker.